Curiosity about the standing instructions behind Anthropic's own chat products has a published answer. A developer who has tried Claude Sonnet 5.6 in a Claude app or on claude.ai, and who wants to see what the model was told before the first user message, can read that text. It is the model's system prompt for those products, and it can be found in the system prompts release notes at https://platform.claude.com/docs/en/release-notes/system-prompts/claude-sonnet-5-6.